**Decision guide: the lowest Anthropic C# SDK 12.x version for a model or message feature**

A project pinned to a 12.x release of the Anthropic C# SDK can find its minimum version by listing what it depends on and taking the latest release among them.

Start with the model. Support for claude-sonnet-5 arrived in 12.33.0 (2026-06-30), and claude-opus-5 followed in 12.39.0 (2026-07-24). Both claude-fable-5-1 and claude-mythos-5-1 came in 12.45.0 (2026-09-01).

Next, check the features the application uses:

- If it handles the stop reason `model_context_window_exceeded`, it needs 12.38.0 (2026-07-23), which added that value.
- If it works with tool addition/removal blocks or `tool_change` events, it needs 12.39.0 (2026-07-24). The `mid-conversation-tool-changes-2026-07-01` beta was added one release later, in 12.40.0 (2026-08-07).
- If it relies on the expanded client-side fallback credit token types or the server-side fallbacks default option, 12.39.0 is again the floor.
- If it uses the `updates` thinking display mode, which was added as a beta, it needs 12.43.0 (2026-08-26). That version also added support for Organization API endpoints.

Consider an application on claude-opus-5 that checks for `model_context_window_exceeded`. The stop reason points to 12.38.0 and the model to 12.39.0, so 12.39.0 covers both. Adding the `mid-conversation-tool-changes-2026-07-01` beta raises the floor to 12.40.0, and adding the beta `updates` display mode raises it to 12.43.0. An application that picks claude-fable-5-1 or claude-mythos-5-1 starts at 12.45.0, which is later than every other release listed here.